finding-contacts is a skill of the Grasp plugin for Claude that covers person-level outreach contacts. It is used when the user explicitly asks for such contacts for a selected set of Grasp companies or buyers. The details in scope include work emails, phone numbers, person LinkedIn profiles, and contacts for CEOs, CFOs, founders or owners.